A solo practitioner who had never used Paxton found Paxton Legal Research in the Claude marketplace and wanted to know what to do first. Paxton's listing sets an order for new users. They get started at https://app.paxton.ai/sign-up, and they connect to Claude only after their account has legal research access. Creating the account comes first, and the connection waits until that access is in place. There is one more possible step on the Claude side: Claude workspace administrators may need to enable the connector. He signed up at the Paxton address, confirmed that his account had legal research access, and then connected Paxton Legal Research in Claude. Had he been working in a workspace managed by someone else, he might have needed that administrator to turn the connector on.